To compare how different models pace themselves, an evaluation engineer at a customer-support software company plans to give each one the same ticket-resolution job and the same token allowance. She wants as many models in the test as possible. The allowance is a task budget, a beta and advisory Messages API setting placed in `output_config.task_budget` with the `task-budgets-2026-03-13` header. The Claude API has the widest support, at 15 models: Claude Fable 5.2, 5.1 and 5; Claude Mythos 5.2, 5.1 and 5; Claude Mythos Preview; Claude Opus 5.6, 5.5, 5, 4.8 and 4.7; Claude Sonnet 5.6 and 5.5; and Claude Haiku 5.5. It is also the only platform that lists Claude Mythos Preview for task budgets, so she runs the full comparison there.